When a Glean search runs out of time, the fix is to ask for less: narrow the query, or add a datasource filter that limits the search to a given app, then try again. When a call is rate limited, the response is to back off and make a single retry. Anthropic's enterprise-search skill (claude-tag-plugins repository) ties the timeout to status `408` and the rate limit to status `429` in its Glean API reference.